Priya manages tooling for a small logistics team. She wants an AI assistant to do three things: read the contents of a shared routing file, run a lookup function when asked, and offer her colleagues a ready-made starting text for writing incident reports. She wonders whether these need three separate integrations.

One Model Context Protocol (MCP) server can cover all three, because MCP servers provide three main types of capabilities. Resources are file-like data that clients can read, such as API responses or file contents, which fits the routing file. Tools are functions that the LLM can call, with user approval, which fits the lookup. Prompts are pre-written templates that help users accomplish specific tasks, which fits the incident report starter. Priya sorts each need into one of these types and builds her server around them.